**Updating PHP code that reads rate limits**

Code that still reads `group_type` from rate limits uses something that was deprecated on 2026-09-18, when a `group` with a `display_name` was introduced in Anthropic PHP SDK 0.50.0. Ten days later, on 2026-09-28, workspace rate limits were extended again. That second change shipped in version 0.52.0 and consisted of `include_inherited` and `source`.